**An easy question can shift where the answer sits**

A parser tested only on hard questions may see reasoning first and the answer second every time, then break on a trivial question. With `claude-opus-5-6`, which thinks by default, the Messages API can return a `thinking` block with its `signature` ahead of the answer, or it can return the answer alone when Claude skips thinking. Position is therefore unreliable. The dependable marker is each block's `type` field, which this Python loop tests on a response named `message`:

```python
for block in message.content:
    if block.type == "text":
        print(block.text)
```